# Troubleshooting Managed Agents Scripts Written with cURL

These entries cover raw HTTP calls for Claude Managed Agents (beta) and the `/v1/files` endpoints of Claude Platform. A session is one run of an agent.

**"The session is running and I need to interrupt it."** Post an event to the session. The `user.interrupt` event below has a `type` and no other field:

```bash
curl -X POST https://api.anthropic.com/v1/sessions/$SESSION_ID/events \
  -H "Content-Type: application/json" \
  -H "x-api-key: $ANTHROPIC_API_KEY" \
  -H "anthropic-version: 2026-10-21" \
  -H "anthropic-beta: managed-agents-2026-04-01" \
  -d '{"events": [{"type": "user.interrupt"}]}'
```

Check that the object sits inside the `events` array and that the path ends in `/events`.

**"I can't work out how to fetch what the agent wrote."** Retrieval covers files that the agent wrote to `/mnt/session/outputs/`. List them with `GET /v1/files?scope_id=$SESSION_ID`, sending `x-api-key`, `anthropic-version: 2026-10-21` and `anthropic-beta: managed-agents-2026-04-01`. Then fetch each one from `GET /v1/files/$FILE_ID/content`, which takes a file ID and is sent with just the key and version headers.

**"My upload command reuses the JSON headers from my session calls."** An upload sends the file as a form field through `-F`. Drop both the JSON `Content-Type` and the beta header so that the command matches this shape:

```bash
curl -X POST https://api.anthropic.com/v1/files \
  -H "x-api-key: $ANTHROPIC_API_KEY" \
  -H "anthropic-version: 2026-10-21" \
  -F "file=@path/to/file.txt"
```

The field name is `file`, and the local path follows the `@` sign.